`DELETE /v1/compliance/apps/chats/{claude_chat_id}`, the Claude API's Delete chat compliance endpoint, answers a successful request with status 200 and a JSON body of this form:

```json
{
  "claude_chat_id": "claude_chat_abc123",
  "id": "claude_chat_abc123",
  "type": "claude_chat_deleted"
}
```

Here `claude_chat_id` names the chat that was deleted, the deprecated `id` repeats that value, and `type` confirms the deletion.